AI Force is the platform HCLTech uses to run IT services for its clients. It is how HCLTech delivers IT support, code remediation, and digital employee services to the enterprises it serves. Anthropic described the platform this way on October 21, 2026, when announcing that HCLTech would integrate Claude and Claude Code into it.